Late on a Thursday, Tomás, the only engineer at an indie game company, notices that several generation jobs sent to Runway for the game's trailer have failed. He needs to see what went wrong with those jobs. He also wants to check which models he can use before he resubmits anything.

Both questions are covered by the Runway Dev plugin in the Claude marketplace on claude.com. The plugin connects to a user's Runway Dev account, and through that connection the user can inspect available models and task errors. Tomás therefore connects the plugin to his Runway Dev account, inspects the task errors for the failed jobs, and then inspects the available models. The same plugin also gives guidance for integrating video, image and audio generation with the Runway API and official SDKs, which is relevant if his integration code needs changes.